**Replacing a certificate that nears 825 days on a Managed Agents cluster**

As the 825-day validity of the dispatcher's certificate runs down, a self-hosted Claude Managed Agents deployment on Kubernetes needs a new one. The dispatcher polls the server for work and assigns sandbox pods to sessions. Renewal takes four commands. The first three are one `openssl` command and the two `kubectl` commands after it, all repeated from the install step "Create the sandboxes' namespace and certificate." The fourth is a rollout restart of `cma-dispatcher`:

```bash
kubectl -n cma rollout restart deployment/cma-dispatcher
```